**A conversation between two developers planning an agent**

Priya was sketching an agent on Claude Managed Agents and asked Tomás to look at one dependency.

"The agent has to look things up in our internal knowledge base," she said. "There's a Model Context Protocol server for it, an MCP server, but it only exists inside our network."

Tomás asked whether the server could be reached from the internet. If it could, he explained, she should skip tunnels and connect directly with the Claude Managed Agents MCP connector. The same rule covers other surfaces: a Messages API app uses the Messages API MCP connector, and claude.ai uses a custom connector.

"It can't have a public endpoint," Priya said. "I also asked about letting Anthropic's IP addresses through the firewall, and inbound traffic from them isn't allowed."

"Those are the two situations MCP tunnels are for," Tomás replied. "A tunnel gives Claude a path to a private MCP server, and searching an internal knowledge base is a standard example."

Priya wanted to know which version of the feature applied to her, since tunnels exist for both Claude Platform and Claude Enterprise. Tomás said hers was Claude Platform, because that version covers apps and agents you build yourself with the Messages API or Managed Agents. He added a caution: on Claude Platform, MCP tunnels are in research preview, so her first task was to request access to the preview.